Where does a Go program enable async tools for Claude Managed Agents? The switch appears among the parameters of the session, next to the agent reference and the environment ID. It is expressed as a union rather than a boolean: selecting the `OfEnabled` variant with an empty struct turns the feature on. The field that holds it in `anthropic.BetaSessionNewParams` is `AsyncTools`.

```go
session, err := client.Beta.Sessions.New(ctx, anthropic.BetaSessionNewParams{
    Agent:         anthropic.BetaSessionNewParamsAgentUnion{OfString: anthropic.String(agent.ID)},
    EnvironmentID: environment.ID,
    AsyncTools: anthropic.BetaManagedAgentsSessionAsyncToolsParamsUnion{
        OfEnabled: &anthropic.BetaManagedAgentsSessionAsyncToolsEnabledParams{},
    },
})
```